**I'm new to clinical NLP. If a note says "cannot exclude pneumonia" or just puts a question mark after a diagnosis, how does Anthropic's clinical-note-extract skill mark that?**

Both count as hedging, so the finding gets `possible` on the `presence` axis. In the assertion scheme of clinical-note-extract, a skill in the anthropics/healthcare repository, `presence` records whether a finding is asserted, denied or uncertain. It takes three values: `present`, which is the default, `absent` and `possible`. Hedging cues such as "possible", "cannot exclude", "?" and "borderline" move it to `possible`. Negation moves it to `absent`, with cues such as "denies", "no evidence of" and "afebrile". So "Possible pneumonia." is coded `possible`, "Denies chest pain." is coded `absent`, and "Patient reports nausea." stays at `present`.